The board-minutes skill in the corporate-legal plugin of Anthropic's claude-for-legal repository explains how to write discussion summaries when the user has provided meeting materials. Claude is to pull the summary content from the slides and the management presentation. The minutes record that the board "received and reviewed" a presentation, and the draft then summarizes what that presentation covered.